To settle who develops publication procedures and resolves authorship issues, a study with multiple investigators might assign those tasks to an Executive Committee. That is one example of how a protocol can describe its publication and authorship policies, and it should point to the Manual of Procedures (MOP) when the details will be kept there. The place for this content is "Publication and Data Sharing Policy," numbered 10.1.11 in `FDA-Clinical-Protocol-Template.md` from the clinical-trial-protocol skill in Anthropic's anthropics/healthcare repository.